**Tests that look like the rest of the suite**

Samuel, a contractor working on a subscription box service, was told in code review that the invoice code needs tests for unusual refund cases. His earlier attempts were sent back because they didn't follow the team's naming and layout habits, which are written down nowhere except in the tests themselves.

Claude Code, a coding agent that reads the repository and edits files, fits when a source file lacks coverage or needs edge-case tests in a project's existing conventions. Samuel points it at both the source file and a directory of existing tests:

```
> add tests for @src/billing/invoice.ts — cover the edge cases around partial refunds. match the style of the existing tests in tests/billing/
```

The prompt names the file to test, the edge cases to cover, and the directory whose style the new tests should match.